**Q: Started in `/claude-api cost-optimize`, ended up building an eval partway through. Do I need to relaunch cost-optimize myself when the eval is done?**

The `/claude-api build-eval` workflow is designed to go back on its own. When it is entered from `/claude-api cost-optimize`, `/claude-api hillclimb`, `/claude-api latency-optimize` or `/claude-api migrate`, it doesn't suggest a follow-on command at the end. It first completes the step that makes the eval durable, which is the decision to commit the eval, commit it with its transcripts, or not commit it. Once your choice is carried out, it returns to the workflow that called it. In your case, expect the commit question for your Claude app's eval and then a return to the cost work.